For a Claude API request to continue after earlier turns, the system prompt or the tool list were edited, the API can discard the `thinking` blocks that the edit invalidated. This does not happen on its own: on models with preserved thinking, such as Claude Mythos 5.1, an enforced check returns a 400 error for a mismatch unless the integration has asked for something else. The opt-in alternative that removes the stale blocks is called `drop_block`.